**Q: Which Claude models did Palo Alto Networks give its developers, and for what?**

Two models were in use at the time of the Claude Platform case study, each assigned to a different job. Palo Alto Networks used Claude 3.5 Haiku for real-time code completion. It used Claude 3.5 Sonnet in IDE code chat, meaning a chat inside the integrated development environment, for complex tasks such as architectural explanation and complex code generation. The case study also gives a reason for placing these tools in the IDE: when development, explanation and debugging tools are integrated there, developers can more easily stay in a flow state, and context switching goes down.